**Q: What happens in the commercial-legal SaaS review when an agreement says nothing at all about AI training?**

Silence is still a finding. The saas-msa-review skill in Anthropic's claude-for-legal repository has Claude match each of seven AI/ML data rights dimensions (explicit grant, implicit grant via policy, anonymization standard, competitive contamination, opt-out scope and durability, output ownership, downstream regulatory chain) to a playbook position. Those positions should be in the `## AI/ML training rights` part of the practice profile, the team's recorded playbook. When the agreement is silent on all seven, the skill's wording is: "The agreement is silent on AI/ML training rights — request an explicit prohibition or a defined carve-out tied to each of the seven dimensions above."